A public library's catalogue helper was connected to three outside services. A developer sent an update listing only a fourth, expecting it to join the others, and afterwards the helper knew only the new one.

In Claude Managed Agents, the array fields of an agent (`tools`, `mcp_servers` and `skills`) are replaced wholesale on an update to `POST /v1/agents/{id}`. The list in the request becomes the whole stored list. To end up with four MCP servers, the developer sends all four entries in `mcp_servers`, the three existing ones plus the new one.

Leaving an array field out of the request preserves it. Sending `null` or `[]` clears it, so this request removes every skill and every MCP server while leaving `tools` untouched:

```
POST /v1/agents/{id}

{"skills": [], "mcp_servers": null}
```